# Design note: a release assistant on the Claude Agent SDK

**Goal.** Build an agent with the TypeScript Claude Agent SDK that runs the team's release procedure, updates an external issue tracker, and never executes a destructive shell command.

**The release procedure becomes a user-invocable skill.** A skill is a markdown file holding knowledge or an invocable workflow, and reusable workflows like deploy, review, and release are what user-invocable skills are for. The agent picks the skill up through `settingSources` plus the `skills` option. It has to exist on disk as `.claude/skills/<name>/SKILL.md`, since the SDK has no programmatic API for registering skills.

**Tracker access goes through MCP.** When Claude needs structured tool access to an external service, the matching feature is MCP, configured with the `mcpServers` parameter.

**The safety rule becomes a hook.** Hooks run deterministic logic on tool calls, whether to audit, block, or transform them. Two routes exist: callbacks given to the `hooks` parameter, or shell scripts that `settingSources` loads. This design uses a `PreToolUse` callback, which checks each Bash command before it runs and denies those containing `rm -rf`.

**Agent teams were considered and set aside.** An early proposal had several Claude Code instances split the release work. Agent teams do offer that arrangement: multiple instances share task lists and message each other directly, and one session serves as team lead, coordinating independent teammates. They are a Claude Code CLI feature, however, and SDK options do not configure them directly. Because this assistant is defined through the options passed to `query()`, the design relies on the skill, the MCP connection, and the hook.